Every quarter, a developer at a film post-production house copies team lists out of Claude Enterprise into a spreadsheet, then scans it for freelancers who have left. The Admin API can supply those lists to a script. A group is a set of organization members, and a group can carry roles.

1. List the groups and save three fields from each: `id`, `name`, and `role_ids`.
2. Use `role_ids` to pick out the groups that carry sensitive roles.
3. For each of those groups, read every page of its members:

```
GET /v1/organizations/rbac_groups/{rbac_group_id}/members
```

4. Compare the member emails with the roster in the identity provider, the studio's sign-in directory.

The script needs an Enterprise Admin API key with the `read:rbac_groups` scope, or with the read-only `read:org_audit` scope. Group endpoints are not available to Claude Console organizations.